**Spend caps and emails in Linked billing**

Spend caps and emails both belong to what an app's customers see when the app uses Linked billing in Claude Platform OAuth. They sit alongside the approval page as the customer-visible parts of the feature. Claude Platform OAuth is a Beta Service, so endpoints, parameters, and behavior can change while the beta lasts, and the service might not be suitable for production use.